**Preparing a complex workflow for Claude to carry out on a desktop**

Before handing Claude a long workflow to perform by clicking and typing, split it into smaller steps that are manageable. State exactly what Claude is supposed to test or accomplish, and give every task clear criteria for what success looks like. Specific goals, explicit success criteria and smaller steps are best practices for computer use, the Claude feature for controlling a desktop environment directly.